Skeptic round 1 was an audit pass over the inventory rows from the first dogfood run of anthropics/code-migration-kit-with-claude-code, which migrated the Python library toml 0.10.2 to TypeScript. It confirmed all 20 of the 20 rows and refuted none. Corrections were still applied, but the audit notes describe them as concerning evidence quality, not types. Examples include wrong line citations and a reference to a rulebook row that did not exist.